**Q: What fields go in the findings JSON for the cwc-workshops SRE agent?**

The `incident-triage-runbook` skill in the "Ship Your First Managed Agent" workshop (anthropics/cwc-workshops) gives a template with ten top-level fields, saved when the agent was handed an incident id. `title` is one line on what users saw, `fix` is the immediate remediation, and `timeline` holds entries of `time` and `event`. Two fields are nested objects: `root_cause` has `ref` and `summary`, while `impact` has `metric`, `baseline`, `peak` and `unit`.

```json
{
  "incident_id": "INC-0000",
  "service": "checkout",
  "title": "one line, what users saw",
  "root_cause": {"ref": "<sha or component>", "summary": "one sentence on the mechanism"},
  "timeline": [{"time": "14:31:18", "event": "what happened"}],
  "evidence": ["one fact per line, with the number or timestamp that proves it"],
  "ruled_out": ["what you checked that turned out not to be the cause, and why"],
  "impact": {"metric": "p99_latency_ms", "baseline": 65, "peak": 3640, "unit": "ms"},
  "fix": "the immediate remediation",
  "caused_by_incident": null
}
```